`CLAUDE_CODE_BG_TASKS_REPORT_RUNNING` changes whether the `idle` session state waits for background work, such as a background subagent or a workflow run. In the TypeScript Agent SDK, `idle` is reported by a `session_state_changed` message (enabled with `CLAUDE_CODE_EMIT_SESSION_STATE_EVENTS=1`) and means Claude Code is waiting for the next prompt. A turn's `idle` message has no fixed order relative to that turn's `result` message, and either can arrive first.